**Design note: the reading list in an onboarding wiki for Claude on Bedrock**

Our service reaches Claude through Amazon Bedrock's `bedrock-runtime` endpoint, which offers the `InvokeModel` and `Converse` APIs with AWS event-stream encoding. New engineers keep asking what to read beyond the setup steps, so the wiki gains a short reading list. This note records what we chose and why.

**Cost entries come from two publishers.** We considered linking to a single pricing reference and decided against it, because Anthropic and AWS each cover the subject. On the Anthropic side, the wiki points to "Cloud platform pricing" in Anthropic's documentation. On the AWS side, the primary link is the Amazon Bedrock pricing page at https://aws.amazon.com/bedrock/pricing/, the AWS pricing reference for developers whose Claude requests go through `bedrock-runtime`. AWS also treats pricing in its Bedrock pricing guide, which the wiki mentions by name next to that link.

**Figures stay out of the wiki.** The list holds links and publisher names only. An engineer who needs a number follows the link to the company that publishes it.

**One background entry is a blog post.** AWS published "Introducing Claude Sonnet 4.5 in Amazon Bedrock", and it serves as further reading for using Claude on Bedrock. The link is https://aws.amazon.com/blogs/aws/introducing-claude-sonnet-4-5-in-amazon-bedrock-anthropics-most-intelligent-model-best-for-coding-and-complex-agents/. The wiki files it under a "Background" heading, apart from the cost entries, and labels it with the model version in its title, Claude Sonnet 4.5.

**Scope.** The wiki page describes our `bedrock-runtime` integration. Bedrock's other endpoint, `bedrock-mantle`, uses the Messages API at `/anthropic/v1/messages` with SSE streaming, and our service doesn't call it.